An instructor at a coding bootcamp is preparing a workshop on summarizing contracts with the Claude API and needs a realistic document that thirty laptops can all fetch. The three-paragraph fake lease from last term was too short to be interesting.

Anthropic's legal summarization example already has one: a publicly available sublease agreement sourced from sec.gov. The Claude Cookbook's summarization recipe uses the same agreement, and the PDF is hosted in the `anthropics/claude-cookbooks` GitHub repository. This Python code loads it straight into memory:

```python
from io import BytesIO
import requests

url = "https://raw.githubusercontent.com/anthropics/claude-cookbooks/main/capabilities/summarization/data/Sample Sublease Agreement.pdf"
url = url.replace(" ", "%20")

response = requests.get(url)
pdf_file = BytesIO(response.content)
```

The spaces in the file name are replaced with `%20` before the download. The resulting `pdf_file` can be handed to `pypdf.PdfReader` for text extraction without ever being written to disk.